**Response shape of List Service Accounts**

List Service Accounts (`GET /v1/organizations/service_accounts`) on the Claude API returns an object with two fields. `data` is an array of ServiceAccount objects. `next_page` is either a string, the opaque cursor for the following page, or null when there are no more results. The endpoint requires an OAuth access token with the `org:admin` scope and does not accept Admin API keys. An empty final page would have this shape:

```json
{
  "data": [],
  "next_page": null
}
```